Lena leads a small customer success team and wants to test a data plugin in Claude before requesting any budget. She is also unsure whether she should set it up herself or go through the person who controls her company's integrations.

For Prophecy DataGPT, Prophecy's plugin for governed data work in Claude, getting started is free. The user signs up for a Prophecy account at the time of connecting. There is also a route for organizations: if a company manages connectors, its admin can add DataGPT for everyone.

Lena's next step is to find out whether her company manages connectors. If it does, she can ask the admin to add Prophecy DataGPT for all staff. Otherwise she can select "Add to Claude" on the plugin's marketplace listing and create her Prophecy account when she connects.